**`EUNKNOWN`: npm install or restriction policy**

`EUNKNOWN` at the start of a Claude Code background session on Windows calls for different responses depending on timing. On an npm installation, if it shows up while `npm install -g @anthropic-ai/claude-code` is replacing the binary, wait for the install to finish and start the session again, and the error clears. If it appears on v2.1.212 or later while no npm install is running, check with the Windows administrator whether a restriction policy blocks the Claude Code executable.